**Checklist: before you share a hillclimb report built by your own adapter**

Run through these points on the `state.json` that your adapter emits in the `hillclimb/v2` schema. A variant is one version of the thing being improved in the eval.

- [ ] **The baseline sits at index 0.** The renderer treats whichever entry comes first in `variants` as the baseline, and arrays keep their order.
- [ ] **The winner is named.** Put its variant id in `summary.best_variant`. Without that field the last variant is assumed to have won, which is wrong whenever the final round was a regression.
- [ ] **Every variant has an `id`.** Values such as `"baseline"` and `"v1"` are typical, and `id` is the only required field. `label` and `description` are optional.
- [ ] **`target` uses an allowed value.** If present, it is `"system_prompt"`, `"skill"`, `"tools"` or `"code"`.
- [ ] **`change_rationale` is markdown.** It is optional and renders above the diffs.
- [ ] **No per-row metric is repeated in `Variant.metrics`.** That `{ [metric_id]: number }` map exists for summary-only metrics. A metric that also shows up in `examples[].results` is ignored in the map, since the UI computes it from the rows.
- [ ] **Metric labels fit the legend.** Fourteen characters is the limit to aim for, and longer ones end in an ellipsis. A metric with no `label` falls back to its `id`, so check long ids too.
- [ ] **The runtime columns are the ones you intend.** Leaving out `perf_fields` gives `cost_usd`, `in_tokens`, `out_tokens`, `web_searches`, `tool_calls` and `latency_s`. A custom list uses entries of the form `{ id, label?, unit? }`, all strings.